Late-mounted repositories, meaning GitHub repositories attached after a Claude Managed Agents (beta) session has begun running, contribute no skills to that session. Their `.claude/skills` directory, where a codebase keeps skills for the agent, is not scanned, because scanning covers only the repositories mounted when the session starts. If you need skills from such a repository, include its `github_repository` resource from the beginning of a new session. That session has to use a cloud sandbox, as the resource is unsupported on self-hosted sandboxes.